**We were granted a model on Bedrock Mantle whose ID the Claude apps gateway doesn't recognize. How do I serve it?**

Two edits to `gateway.yaml` are needed. First, add an entry to the top-level `models:` block whose `upstream_model` maps the `mantle` upstream's name to the Mantle model ID. Second, put that entry's `id` in the upstream's own `models` field, because only models listed there are sent to Amazon Bedrock's Mantle endpoint.

In this example, `my-model` and `<mantle-model-id>` are placeholders for your own values:

```yaml
upstreams:
  - name: mantle-main
    provider: mantle
    region: us-east-1
    models: [my-model]
    auth: {}
models:
  - id: my-model
    upstream_model:
      mantle-main: <mantle-model-id>
```

Every gateway replica must run Claude Code v2.1.283 or later to use the `mantle` provider.